**Version history of `Usage credits required for 1M context`**

`Usage credits required for 1M context` has behaved differently across Claude Code releases. On versions before v2.1.172, the error repeated on every subsequent request, including `/compact`; run `/clear` on those versions to recover. Before v2.1.268, the message didn't mention restarting and ended with this text:

```text
run /usage-credits to turn them on, or /model to switch to standard context
```